**Q: Deal breakers in `/review-contract`: what counts?**

They make up Tier 1, "Must-Haves (Deal Breakers)," in the Negotiation Priority Framework that the skill uses to order proposed contract edits. The `/review-contract` skill, in the Legal plugin of Anthropic's knowledge-work-plugins repository, defines Tier 1 as issues the organization cannot proceed without resolving, and lists four:

- Liability protections that are uncapped or materially insufficient.
- Missing data protection requirements for regulated data.
- IP provisions that could jeopardize core assets.
- Terms that conflict with regulatory obligations.

Tier 2 holds strong preferences with negotiation room, and Tier 3 holds items that can be conceded strategically. The skill says never to concede a Tier 1 item without escalation.